**A memory-write alert on the Linux servers**

A security operations analyst sees a new alert from the endpoint protection agent on several Linux development servers. A process wrote to `/proc/self/mem` right at launch, and the process is Claude Code. The same alert then arrives from a developer's WSL environment.

This behavior is expected. On third-party (3P) installs without the Admin Console, Claude Desktop v19.28495.1 (2026-12-15) changed Claude Code on Linux SSH hosts and in WSL to write once to its own process memory, `/proc/self/mem`, as it starts. The write goes to Claude Code's own memory, and it happens a single time at start.

If endpoint security reports it, the action to take is to allow it for Claude Code. The analyst adds that allowance for the Linux SSH hosts and the WSL environments.